**Q: In Claude Code, if a file was already viewed with `cat` through Bash, `Edit` doesn't need a separate `Read` first anymore, does it?**

That's right, from Claude Code 2.1.89. The release changed the `Edit` tool to work on files viewed via `Bash` with `sed -n` or `cat`, without requiring a separate `Read` call first. Those two commands are the ones named for this behavior.

A related improvement arrived in the same version: the Bash tool warns when a formatter or linter command modifies files that were previously read. The warning is meant to prevent stale-edit errors, where an edit is attempted against contents that the formatter or linter has since changed.